Luis keeps his PuTTY key, which has no passphrase, on his department's network share. A coworker's `.ppk` key works in Claude Desktop on Windows without extra steps, but Luis's key is never converted.

Claude Desktop normally gives the OpenSSH program `ssh`, which can't read `.ppk` files, a copy in OpenSSH format for SSH remote sessions. It doesn't convert the key in these cases:

* The key has no passphrase, and its file is on a network share, on a different drive from the application-data directory, or encrypted by Windows.
* Only `~/.ssh/config` names the file.
* The device runs a version of Claude Desktop before 18.35363.0.

Luis falls under the first case. The remedy is the same for all three: export the key in OpenSSH format, then select the exported file as the connection's identity file.